**Stopping mods from reloading in a headless session**

When the files of a mod under `.claude/skills` are edited, a headless Claude Code session picks up the change by reloading the mod. Release 2.1.321 introduced this. A user who would rather not have mods reload on file changes can disable the behavior, and the switch for doing so is the setting `CLAUDE_CODE_PLUGIN_DIR_WATCH=0`.